Priya leads a team moving a billing service from one language to another with several Claude Code agents working in parallel. Reading two translated files, she notices that each agent handled missing values in its own way, and she wonders where such decisions are supposed to live.

The Claude Code Migration Kit (GitHub repository `anthropics/code-migration-kit-with-claude-code`) answers with `templates/RULEBOOK.md`, a template for a "Translation Rulebook" from a source language to a target language. Its meta-rule reads: "if two agents could answer a question differently, the answer goes in this file." Every implementer, reviewer and fixer reads the rulebook before touching code, and the template tells them to read the whole document first. Priya fills in the template, writes the missing-value decision into it once, and every agent then works from the same answer.